Most dimensions that don't apply to an organization come back as `null` from the beta Usage and Cost Analytics API on Claude Platform, but some make the request fail. One failure happens when teams aren't available to the organization and the request uses `rbac_group_id`. Another happens when the caller holds anything other than a parent organization's key and tries to group or filter by organization, using the `organization_id` dimension or the `organization_ids` filter.